**What URL do I hit to follow a Managed Agents session live on Amazon Bedrock? I have a session ID and a region, nothing else.**

Send a GET request to the Stream Events endpoint, which is part of the Managed Agents beta API on Amazon Bedrock:

```
https://bedrock.$AWS_REGION.amazonaws.com/anthropic/v1/sessions/$SESSION_ID/events/stream
```

Your two values go in different places. The AWS region is part of the hostname, between `bedrock.` and `.amazonaws.com`. The session ID is part of the path, between `/sessions/` and `/events/stream`. Keep the `/anthropic/v1` prefix in front of `/sessions`.

The endpoint answers with server-sent events from that session. When you write the handler, remember that the result of a built-in tool call can arrive as either a `user.tool_result` event or an `agent.tool_result` event, so handle both.